`Invalid access token` is the auth error covered by the error-codes reference in the team-chat skill of the Zoom plugin, a partner-built Claude plugin in anthropics/knowledge-work-plugins. The reference gives three common causes. The first is the wrong token type, meaning a bot token was used for a user API or vice versa. The second is missing scopes. The third is a token that has expired or been revoked.